**How to build a first eval set for an AI-native SDLC**

Anthropic's article "The path to an AI-native SDLC: where and how to start" (December 17, 2026) places eval building inside Step 1, where a team agrees on its overall targets for the software development lifecycle (SDLC). It defines evals as test cases that define correct results for a team, and it advises looking for them in the team's own repos.

1. **Collect raw material from three places.** Begin with incidents, reverts and fix-forwards. Add bugs that review missed. Then gather review comments that found real problems.
2. **Consider Anthropic's precedent.** The authors report that they built their reviewer's eval set from past pull requests (PRs) that caused incidents, along with the reverts and fix-forwards for those PRs. Engineers who knew the code confirmed each bug.
3. **Use tooling where it helps.** `/eval-builder`, in beta as of the article's date, can help a team build an eval set from its own PRs.
4. **Mine session transcripts, if the team saves them.** Point Claude at the transcripts and ask how engineers actually used the skill or workflow being evaluated. Claude can pull out the tasks people gave it, the places where they corrected it, and the models, settings and costs involved. The corrections make good test cases.
5. **Start small.** A small sample serves as the first eval set. Test Claude's work against the team's own code and reviewers, and keep this step short.